**`permission_policy` on the `bash`, `edit` and `glob` blocks**

`permission_policy` is an optional attribute of the `bash`, `edit` and `glob` blocks under `tools.agent_toolset_20260401.configs`, the list of per-tool overrides in `anthropic_beta_bedrock_agent`. That resource of the Anthropic Terraform provider defines a Managed Agents agent on Amazon Bedrock. The policy applies to the tool whose block contains it, and it controls whether calls to that tool are auto-approved or require confirmation.

```terraform
tools = [{
  agent_toolset_20260401 = {
    configs = [{
      bash = { permission_policy = { always_ask = {} } }
    }]
  }
}]
```